A hardware maker is automating a cleanup bot that removes files from Claude projects when they match a blocklist of unreleased product names. A teammate asks how to undo a removal when the match turns out to be wrong.

With a Compliance API hard-delete, there is no undo. Content removed through a `DELETE` endpoint is not retained, the deletion is permanent, and no recovery window follows. The caller of the endpoint controls that outcome.

Any workflow that might hard-delete, such as one enforcing data loss prevention rules, should put retrieval first. The bot's order of operations becomes: fetch the target content through the Compliance API, write it to the company's own archive, and only then issue the `DELETE`. If a match later proves mistaken, the archived copy is what remains. The content endpoints for chats, files and projects serve Claude Enterprise data only.